**Q: The Chat SDK × Claude Managed Agents quickstart has a sidebar of past conversations, so I assume there's a database table linking chats to agent sessions. Which database does it use?**

None. In this anthropics/claude-quickstarts project, the browser's conversation ID is the Managed Agents session ID, so no mapping and no database exist. The sidebar is built from `sessions.list`, and an old transcript is replayed from the session's event log with `sessions.events.list`.

Two of the app's routes front those calls. `GET/POST /api/sessions` maps to `/v1/sessions` for listing and creating sessions, and `GET /api/history` maps to `/v1/sessions/{id}/events` for replay. The server itself stores nothing.